Two players in a mobile trivia game submit nearly identical custom questions. The developer checks submissions in groups through the Claude API and has been matching flagged ones back to the database by comparing text, which breaks when entries look alike.

Anthropic's batch content moderation example solves this with numbering. Before building the prompt, the Python code wraps every message in an XML-like tag that carries an ID taken from `enumerate`:

```python
messages_str = "\n".join(
    [f"<message id={idx}>{msg}</message>" for idx, msg in enumerate(messages)]
)
```

The prompt sent to `claude-haiku-4-5-20251001` asks for a JSON list of violations in which each entry has an `id`. That `id` corresponds to the message's position in the batch, so the developer can index back into the original list with `messages[violation["id"]]` and find the exact submission, however similar its neighbors are.